**We have good per-call logs on our Claude API agent, with timestamps and `usage` on everything. My teammate still wants to walk through the code before we tune latency. Isn't that redundant?**

Your teammate is right. Logs give you numbers, but the code is the only place to find the structural facts behind them. Read the request-building code and the agent loop with four questions in mind:

- What does each call send, and is it cached?
- How many calls does one task make, and what happens between them?
- What does the model write, counting its thinking as well as visible text?
- What does the user see while all this is going on?

Reading code costs nothing in API spend, and the answers point to which changes fit your workload.